**Accepting edits when user-turn images must be capped**

Images returned in a `tool_result` can be cleared by server-side context editing, but a client that has to enforce its own limit on media in user turns must remove content it already sent to the Claude API. With preserved thinking, which verifies replayed `thinking` blocks against the earlier conversation, each crossing of that limit counts as an edit, and the client has to accept it. The removal should follow a deterministic rule and go below the limit by a margin, a target called cap minus headroom.